OpenTelemetry export in Claude Code streams per-user token and cost metrics into your own observability stack in near real time, and no other reporting option does that. It works on every setup: Claude for Teams or Enterprise, the Claude Console (API), and cloud providers (Amazon Bedrock, Google Cloud's Agent Platform, and Microsoft Foundry).